The Claude API quickstart programs for Python, TypeScript, C# and Go share one structure. Each program creates an Anthropic SDK client and sends a single Messages API request. That request sets the model to `claude-opus-5-6` (C# and Go name it through SDK constants), caps output with a max tokens value of 1000, and passes a messages list containing one user message. The program then iterates over the content blocks in the response and prints only those that are text. The Python version shows the pattern:

```python
import anthropic

client = anthropic.Anthropic()
message = client.messages.create(
    model="claude-opus-5-6",
    max_tokens=1000,
    messages=[{"role": "user", "content": "What should I search for to find the latest developments in renewable energy?"}],
)
for block in message.content:
    if block.type == "text":
        print(block.text)
```